Thinking support in the Opus family on Claude Platform covers seven model IDs: `claude-opus-5-6`, `claude-opus-5-5`, `claude-opus-5`, `claude-opus-4-8`, `claude-opus-4-7`, `claude-opus-4-6`, and `claude-opus-4-5-20251101`. Thinking is the work Claude does on a problem before giving its answer. Of these IDs, only `claude-opus-4-5-20251101` ends in a date.